A stress analyst named Wen hears that forty versions of a lifting lug were generated automatically overnight. She asks whether they arrive already judged for strength, or whether the evaluation is still her job.

It is still hers. The versions came from design-space-explore, a skill in the Claude for Manufacturing plugin that generates CAD variants in Autodesk Fusion, and that skill does not run analysis. It produces two things: the variants, and a manifest describing them with one row per variant. An analysis tool or a person then evaluates each variant and returns results. Another skill, `trade-study-report`, consumes those results. For Wen the order is fixed: she receives the variants and the manifest, she or her analysis tool evaluates each lug, and her results go on to `trade-study-report`. The design-space-explore skill decides nothing about the trade study itself.